**Q: I'm new to this. Each row in our Claude Enterprise cost report has both `amount` and `list_amount`. Are those dollars, and why are there two?**

They are fractional cents, not dollars, and both arrive as strings. An `amount` of `"250"` means 250 cents, or $2.50. In rows from `GET /v1/organizations/analytics/cost_report`, `amount` is the cost after discounts but before credits, while `list_amount` is the list price before any discount. Because `amount` is pre-credit, credits are not subtracted from it. The `currency` field on each row is currently always `"USD"`.

This endpoint is one of the legacy reports for Claude Enterprise plans and requires an API key with the `read:analytics` scope. New integrations should call `GET /v1/organizations/analytics/cost`.